Compaction of a Claude API conversation creates a point where the prompt cache is going to break anyway, which makes it a good place for a wanted model change or top-level `effort` change. Timing matters: apply the change on the first request after the compaction, and leave the request that triggers the compaction unchanged. The other suitable place for either change is between conversations.